Of the four meters in a cache probe's output, only `cache_read_input_tokens` triggers the failure exit. A cache probe is a scratch script that tests Claude API prompt caching with two byte-identical requests, and it prints `input_tokens`, `cache_creation_input_tokens`, `cache_read_input_tokens` and `output_tokens` for each of them. The script exits non-zero if the second request's `cache_read_input_tokens` is zero. The remaining values are printed for the developer to read. Each run spends real tokens.